**GitLab and Gerrit items frozen in Claude Desktop's Code tab**

When GitHub pull requests appear in the Code tab's pull request bar but GitLab merge requests and Gerrit changes are neither refreshed nor added, a third-party (3P) Claude Desktop deployment is behaving as it does with nonessential services blocked. The key for that is `disableNonessentialServices`. A quiet bar does not mean that all such checks have ended: unless "Block nonessential telemetry" (`disableNonessentialTelemetry`) is also enabled, Claude Code itself may continue to check GitLab or Gerrit.